The CONTRIBUTING.md of the GitHub repository anthropics/k12-teacher-skills ends with a short heading, "Questions", whose whole instruction is "Open a discussion on GitHub." Contributors who have something to ask are thus sent to a GitHub discussion. The repository holds the source code and evaluation framework for the agent skills included with Claude for Teachers.